An instructional coach is preparing a staff session and needs to tell teachers how to hand Claude a math lesson for leveling. Some have PDFs, some have links, and some have only a topic in mind.

Anthropic's `k12-lesson-differentiation` skill covers each case in its math reference with four scenarios. In Scenario A, a lesson was produced or discussed earlier in the conversation, and Claude is told to use it directly without asking the teacher to share it again. Scenario B is an uploaded lesson, and Scenario B2 is a lesson linked by URL. In Scenario C no lesson is present, and Claude is to ask before proceeding: "Happy to differentiate. Do you have a specific lesson in mind? You can paste it, share a file, or tell me the grade + topic + standard and I'll work from that."